A greenhouse control agent checks sensors through tools, and its developer wants to tell Claude Opus 5.5 "the vents are locked until the storm passes" for this turn only. Deleting the note afterwards would edit the history, which breaks preserved thinking, the Claude API check that a replayed `thinking` block follows an unchanged conversation.

A turn-scoped system message fits. It is a `role: "system"` message with `clear_at: "next_user_message"`, appended after the tool results. The app removes nothing: every earlier copy stays in place in the messages it replays. This form needs a beta. Without the beta, the note goes in a text block after the `tool_result` blocks, and that block is also left where it is on later requests.

One model-specific warning applies. On Claude Sonnet 5.5, neither form should be sent after every tool result.